# Incident Walkthrough: A Leaked Tunnel Token on Kubernetes

An on-call engineer learns that the token for her team's MCP tunnel may have been exposed. The tunnel runs on Claude Platform, where MCP tunnels are in research preview, and it was deployed with Helm. The same response would apply if the TLS keys or the proxy host were the suspect. (Claude Enterprise has its own steps for a compromised tunnel.)

**First, she stops the tunnel stack.**

```bash
helm uninstall mcp-tunnel -n mcp-tunnel
```

Helm uses this one command for both breach response and ordinary teardown. On Docker Compose the two differ: `docker compose down --timeout 0` during a suspected breach, plain `docker compose down` otherwise.

**Second, she detaches the upstream MCP servers**, the servers that sit behind the tunnel. That means two changes: removing them from every Managed Agent session that uses them, and making the application stop sending their URLs in the `mcp_servers` block of its Messages API requests.

**Third, she archives the tunnel.** Archiving invalidates the tunnel token and detaches the domain. She does it from the **MCP tunnels** list in the Claude Console, although the API offers archiving too.

**Fourth, she reports** the suspected compromise to Anthropic support.

**Fifth, she re-provisions a fresh tunnel** and rotates any OAuth tokens that the affected MCP servers issued.

**Sixth, she holds the new tunnel back.** A colleague wants service restored at once, but the proxy, cloudflared and MCP server logs covering the suspected compromise window have to be inspected before the replacement goes online.